A warehouse supervisor authorizes an outside service for Claude in Excel on a shared shift computer and wonders whether the night supervisor, who uses the same operating system login, inherits that authorization. In Claude for M365, usually yes. Client registrations plus access and refresh tokens for authorized connectors are kept in the IndexedDB database `claude-mcp-gateways`, which is scoped to the connector's address and not to the individual user.

There is one exception. If the entry was made while signed in to an organization that manages the add-in from the Enterprise Admin Console, it also holds the IDs of that organization and of the user's account. The add-in then uses the entry only while that account is signed in to that organization. Otherwise, separate operating system accounts keep the supervisors' connector registrations apart.